Nadia, a bioinformatician, is following a colleague's old setup notes for Claude Code. The notes tell her to install a quality-control skill for single-cell RNA data from Anthropic's life sciences collection, but she cannot find it among the available skills.

The notes are out of date. Four skills (domain-specific workflows that extend Claude's expertise) were removed from the Life Sciences Marketplace for Claude Code, in the GitHub repository anthropics/life-sciences:

- `instrument-data-to-allotrope`
- `nextflow-development`
- `scvi-tools`
- `single-cell-rna-qc`

The one in Nadia's notes is `single-cell-rna-qc`, the last on that list. The repository's README names these four under the heading "Removed Plugins." She can update the notes by striking any of the four names and checking against the skills that the marketplace lists as available: Clinical Trial Protocol, Scientific Problem Selection, Clinical Trial Forecast and Binder Gauntlet.